**Checking a subagent's work in Claude Code**

When Claude Code hands work to a subagent through the Task tool, a developer may want to test the result against quality criteria, start a follow-up action based on it, or record the activity for debugging or auditing. The Stop hook, which fires when Claude finishes responding, concerns the main agent. A parallel event covers the moment a Task-created subagent completes its action, and it behaves and is configured just like Stop. In the settings JSON, that event is written as `SubagentStop`.